**Q: So I got this block full of unreadable text with type `redacted_thinking`. It looks like junk. Safe to strip it from the history?**

Keep it. The Claude Messages API returns a `redacted_thinking` block when portions of the model's thinking were safety-redacted. The block's `data` string holds those contents in an opaque, encrypted form, so it has no readable content to show a user or to parse.

When you continue a multi-turn conversation, pass `redacted_thinking` blocks back to the API unchanged. If your code filters the response `content` array before storing it as conversation history, make sure that this block type survives the filter with `data` exactly as it arrived.